**Reference: Tools in the Merchkit Plugin for Claude, Grouped by Subject**

Merchkit is an AI-Native product catalog, and its plugin in the Claude marketplace lists 24 tools. This reference sorts them into three groups according to the subjects in their names.

**Attributes and schema (8 tools).** Four tools are named for attributes and four for attribute classes, with the same verbs in each set.

```
create_attribute
get_attribute
list_attributes
update_attribute
create_attribute_class
get_attribute_class
list_attribute_classes
update_attribute_class
```

**Entities and related catalog data (11 tools).** Entities have the same four verbs as attributes. The other seven tools in this group are named for variants, references, completeness, channels, events and jobs.

```
create_entity
get_entity
list_entities
update_entity
list_variants
get_references
get_completeness
list_channels
list_events
get_job
list_jobs
```

**Grid views (5 tools).** The grid view group has create, get and list tools, plus two tools whose verbs appear nowhere else in the plugin's tool list, one beginning with `reorder` and one with `set`.

```
create_grid_view
get_grid_view
list_grid_views
reorder_grid_views
set_grid_view_column_visibility
```

Among the attribute, attribute class, entity and grid view tools, the names beginning with `list_` use the plural, as in `list_entities` and `list_attribute_classes`. Their `create_` and `get_` counterparts use the singular, as in `get_entity` and `create_grid_view`. The job tools follow that pattern too, with `get_job` and `list_jobs`.

Merchkit keeps the full documentation for its Claude plugin at https://docs.merchkit.com/developers/mcp.